**Supplying retrieved text up front or from a tool**

Applications that do retrieval-augmented generation (RAG) with the Claude API can obtain their passages at different moments. One application looks up text before calling Claude and includes it in the user message. Another exposes a lookup tool and sends the passages back inside the tool result once the tool has run. The same kind of content block covers both designs, because `search_result` blocks are accepted in a user message as well as inside a tool result.